Dev runs a landscape design studio and is no programmer. He would like AI help with his team's chat, but he worries about having to learn special commands, sort out sign-in and access himself, and fix message formatting by hand.

The Slack plugin for Claude Cowork, which works through the official Slack MCP server, is used in two stages. First Dev connects his Slack workspace. From then on he interacts naturally with his channels and conversations, writing requests in everyday language. One prompt that the plugin's marketplace listing suggests is "Generate my standup update from yesterday's activity".

On his remaining worries, the listing makes a direct statement: "The plugin handles authentication, permissions, and Slack formatting automatically." By that account, the plugin takes care of all three for Dev without manual work.